For an application that wants refusal fallback configured on the server side of the Claude API, the setting to use is a parameter named `fallbacks`. A Go developer, for instance, can see it in use in the runnable programs under `examples/` at `https://github.com/anthropics/anthropic-sdk-go`. Every other Anthropic SDK repository demonstrates it the same way in its own language, with Rust as the one exception.